**I'm new to MCP. My server has a few carefully worded instructions that I'd like to hand to whatever app connects to it. Is there a standard feature for that?**

Yes. The Model Context Protocol (MCP) calls that feature prompts. It is a standardized way for a server to expose prompt templates to clients, so the server can supply structured messages and instructions for interacting with language models.

A connected client can do three things with them. It can discover which prompts are available, retrieve the contents of a particular prompt, and provide arguments that customize it. A code review template, for instance, can accept the code to review as an argument. In MCP specification version 2026-07-28, discovery uses the `prompts/list` request and retrieval uses `prompts/get`.